**Cloud provider base URL: checks for Claude Code**

A cloud provider base URL, such as **Bedrock base URL** on the Enterprise Admin Console's **Connection** page, is the address to which Claude Code sends model requests. It must be the final address, because Claude Code doesn't follow a redirect of a model request to another server. Before an interactive terminal session uses the address, each developer approves it in a prompt, so admins should tell developers to expect that. A cloud credential or custom request headers in the computer's managed settings can stop Claude Code from using the connection.